**Q: My `~/.ssh/config` has an alias `devbox` that goes through a jump host. I put `devbox` in `sshHostAllowlist` for Claude Desktop on 3P. Is that the right format?**

No. `sshHostAllowlist`, which turns on SSH sessions in Code for listed hosts, needs the `HostName` value from `~/.ssh/config`, not the alias. Add the jump host as well.

Each entry is a hostname or a wildcard. A wildcard such as `*.corp.example.com` also matches the bare `corp.example.com`:

```json
{
  "sshHostAllowlist": ["*.corp.example.com", "jump.example.net"]
}
```

Edit the list with care once people depend on it, because removing a host ends that host's sessions and terminals within minutes.